**Troubleshooting Okta tokens for Claude API Workload Identity Federation**

With Workload Identity Federation (WIF), an Okta service app requests a JWT through the `client_credentials` grant and exchanges it with Anthropic for a short-lived access token. The checks below cover both halves.

*Okta rejects the token request.* Look at the scope first, because Okta refuses `client_credentials` requests that lack a granted one. The custom authorization server needs a scope that the app can request, such as `anthropic.access`, plus an access policy containing at least one rule that lets this app request it.

*The scope and policy are correct, and the request still fails.* Inspect the app's Demonstrating Proof of Possession (DPoP) setting. The example request, a POST to the issuer's `/v1/token` endpoint with a scope and a signed `client_assertion`, might need that requirement disabled. Any production configuration should still satisfy your organization's security requirements.

*Okta issues a token, but it does not work with Anthropic.* Examine the token endpoint URL. A path of `/oauth2/v1/token`, with no authorization server ID, belongs to the Okta org authorization server. Outside parties cannot validate its tokens, since Okta does not publish signing keys for them. Switch to a custom authorization server, whose issuer URL looks like `https://<your-domain>.okta.com/oauth2/<auth-server-id>`. The built-in default server at `/oauth2/default` qualifies.

*The server is right, but the audience differs.* Decode the JWT and read `aud`. Anthropic checks it against one fixed value, `https://api.anthropic.com`, so the authorization server's audience must be set to that URL.